**Do custom tools ask for approval by default?**

*I never set a permission policy on my Managed Agents custom tools. I figured the default would be to ask me first. Is it?*

The default is `always_allow`, which allows the call. The server evaluates a custom tool's `permission_policy` for every call, and there are three choices. `always_allow` permits it, `always_ask` requests a `user.tool_confirmation` first, and `auto` judges each call individually and may allow it, ask or refuse it. To require approval, add this field to the tool's definition:

```json
"permission_policy": {"type": "always_ask"}
```

Your client, which is what runs custom tools, finds the server's decision in `evaluated_permission` on the call's `agent.custom_tool_use` event. The policy is set when creating the agent with `POST /v1/agents` on the Claude API, a beta endpoint that needs `managed-agents-2026-04-01` in `anthropic-beta`.